Any conversation that continues long enough on the Claude API will get close to the model's context window limit, and the same holds for agentic workflows. These applications need a way to manage their context as it builds up. The primary strategy for that job is server-side compaction.